Upcoming weather, air quality, hail threats and precipitation timing are the four forward-looking subjects that each get their own tool in one Claude marketplace plugin. For a general forecast there is `xweather_get_forecast_weather`; for air quality, `xweather_get_forecast_airquality`; for hail, `xweather_get_forecast_hail_threats`; and for when precipitation is expected, `xweather_get_forecast_precipitation_timing`. Together they make up the forecast tools of Vaisala Xweather.